Code that converts a Claude API model ID into an Amazon Bedrock model ID can, for the Claude 4.6 generation and later, put `anthropic.` in front of it. That turns `claude-opus-5` into `anthropic.claude-opus-5` and `claude-sonnet-4-6` into `anthropic.claude-sonnet-4-6`. The rule needs one special case: Claude Opus 4.6 also carries a `-v1` suffix on Bedrock, which gives `anthropic.claude-opus-4-6-v1`. Apart from that exception, these Bedrock IDs have the form:

```text
anthropic.claude-{name}-{major}[-{minor}]
```